**Claude Tag access toggle: the default off state**

The Claude Tag access toggle is off by default on both the Team and Enterprise plans. In that state, anyone in the connected Slack workspace can use Claude, even people who have no Claude account, and anyone in a channel where Claude Tag has been added can address it. The off state also has a billing consequence: a DM from a member who hasn't connected a Claude account can bill to the organization.